**Text chunking in a RAG pipeline**

Text chunking is the step that breaks documents into smaller pieces, called chunks, in a RAG (Retrieval Augmented Generation) pipeline, such as one built with Claude on Google Cloud's Vertex AI. It ranks among the most critical steps of the build, since the way documents are divided directly affects the quality of the entire system. A poor chunking strategy can place irrelevant context into prompts, and the AI may then give completely wrong answers.